A mobile developer notices an odd pattern in Claude Code that only shows up across days: something set up on Monday behaves differently in Wednesday's session. He wants to report it, but the session he has open shows only half the story, so he has started collecting screenshots from older ones.

The `/feedback` command can carry that history. Claude Code 2.1.141 (May 13, 2026) changed `/feedback` so that it could include recent sessions, for issues spanning more than the current session. Two ranges were available: the last 24 hours or the last 7 days. Since his problem stretches from Monday to Wednesday, the 24-hour range is too short. He runs `/feedback` and includes the sessions from the last 7 days.